**Four Audiences for Docfarm, Compared**

The Claude marketplace listing for Docfarm, a plugin that hosts and tracks documents made with AI, names four audiences and gives each a different use.

| Audience | What the listing says they do with Docfarm |
|---|---|
| Founders | Share pitch decks and investor updates, tracking which page gets the most or least attention |
| Sales teams | Share presentations and RFP responses |
| Consultants | Co-edit findings and rebuild old decks into mobile-responsive pages |
| Agencies and creators | Distribute media kits, templates, pitches and help docs through a single permanent link |

The founders' case relates most closely to engagement tracking. For any shared link, Docfarm reports who opened it, how many page views it has had in total, and the time spent per section.

The consultants' case draws on two other capabilities. One is file conversion: according to the listing, static PDF and PowerPoint (PPTX) files can be rebuilt inside the Claude chat as interactive web pages reachable through multi-device links. The other is collaboration, since teammates can be invited by email to view, comment or edit from whichever AI agent they use.

Docfarm users can also bring outside material into their documents. The listing names Notion, Google Drive, Dropbox, Granola and Wispr Flow as places to pull data from, and allows for other data as well.